**Q: I assumed the Claude Java SDK's fallback interceptor would swallow a failing backup model and try the next one. My non-streaming call threw instead. Did I wire it wrong?**

A: Your wiring may be fine, because the assumption is what's off. `BetaRefusalFallbackInterceptor`, the Java SDK's form of client-side refusal fallback (beta), raises the error when a non-streaming retry fails. Python and TypeScript behave the same way. Continuing to the next entry after an error is what the C# and Ruby SDKs do.

To double-check the setup, the state comes from `BetaFallbackState.create()` and is passed through the request options builder:

```java
BetaFallbackState state = BetaFallbackState.create();
RequestOptions.builder().fallbackState(state)
```

Catch the exception around your call and decide there what to do with a failed retry.